Earnings and transcripts in S&P Global data are covered by four tools in one Claude marketplace plugin. The latest and the next earnings have separately named tools, `get_latest_earnings_from_identifiers` and `get_next_earnings_from_identifiers`, next to `get_earnings_from_identifiers`. Transcripts are matched by `get_transcript_from_key_dev_id`. These tools come with S&P - Deterministic Retrieval, whose listing counts transcript intelligence among the uses it is ideal for.